Deciding whether to hand work to AI, at what moment and in which part of the building process is one skill a product person, designer or maker can pick up on Claude Academy. Two others come with it: writing a reusable brief that supplies AI with one's values, constraints and context, and explaining what AI Fluency is and how it relates to one's own role. All three are the stated outcomes of lesson 1 in the course "AI Fluency for builders".